**After a token leak on our Claude Enterprise MCP tunnel, the Owner asked me for a list of CAs in use. Is checking the running production install enough?**

No. Print the certificate authority (CA) fingerprint for every install of the tunnel. That includes stopped installs and any that share a cluster or host.

Make sure that each command targets the right install. On Helm, use that install's own name and cluster context. On Docker Compose, use its own deployment directory. An added host uses the CA of its first host.

The printed fingerprints start the list of CAs that should be on the tunnel. You then add any other CA that a proxy might still serve, and the Owner compares the result with **Certificates** on the tunnel's page.